Version `code_execution_20260120` of the code execution tool became supported in seven Claude API SDKs on June 18, 2026: Python, TypeScript, Go, Java, Ruby, PHP and C#. Adopting it took one setting on the tool:

```
type: "code_execution_20260120"
```

No beta header was required to use this version.